**How to get the Claude for Small Business plugin working for your company**

The Claude for Small Business plugin is something a small business installs and then adjusts so that it fits that particular business. Claude Academy's resource "How to install and use the Claude for Small Business plugin" covers four activities:

1. Install the plugin.
2. Look through what it contains.
3. Customize it for your business.
4. Run your first task.

Finishing the resource leaves you with two concrete results: a plugin tailored to your business and one task already completed with it.

Among the workflows the plugin includes are three that match recurring jobs in a small company: planning payroll, closing the month, and getting a Monday brief. If you are unsure what those workflows involve, open the companion Claude Academy resource, "Using Claude for your small business". It walks through those same three workflows and shows what Claude does at each step of them.

A reasonable order is to complete the installation resource first, since it ends with a customized plugin and a finished task, and then to follow the walkthrough for the workflow you care about most. An owner who dreads month-end bookkeeping, for instance, might go straight to the part about closing the month once the plugin is set up.